The `betas` list of an `anthropic_beta_vault` resource, which holds extra values for the `anthropic-beta` header, can be edited without replacing the vault. When that list is the only thing changed, the Anthropic Terraform provider (public beta) updates the resource in place. If the API stops accepting one of the values, correct the list and then run:

```shell
terraform apply -refresh=false
```